# Change Review: "Block Anthropic's Crawler by IP Address"

**Proposed change.** A team wants to opt its website and its `docs` subdomain out of crawling by ClaudeBot, Anthropic's robot for collecting potential training content. The author took the list of crawler IP addresses that Anthropic provides and proposed denying every address on it.

**Reviewer: the list tells you who a crawler is.** A source IP address that appears on the list indicates that the crawler is coming from Anthropic. That makes the list useful for identifying traffic, but denying those addresses is the wrong mechanism for an opt-out.

**Reviewer: an IP block undermines the goal.** Opting out of Anthropic's bots requires a change to robots.txt, the file where a site states its crawling rules. Blocking the addresses the bots operate from impedes Anthropic's ability to read that file. As a result, the block may not work correctly and may not persistently guarantee the opt-out.

**Requested replacement.** Drop the IP rules and put this in robots.txt in the top-level directory, which blocks the bot from the entire website:

```
User-agent: ClaudeBot
Disallow: /
```

**Reviewer: cover the subdomain.** The rule must be added for every subdomain being opted out, so the `docs` subdomain needs the same two lines in its own robots.txt.

**Author's question: some pages sit behind a CAPTCHA. Will the bot try to get past it?** It will not. Anthropic's bots respect anti-circumvention technologies, and Anthropic does not attempt to bypass CAPTCHAs on the sites it crawls. The opt-out itself still belongs in robots.txt.